"I pressed cancel, so why did the order for two hundred roses still go through?" asks a florist using an agent that restocks her shop. The cancel button sends the `user.interrupt` event of Claude Managed Agents (beta). That event stops the model response immediately, but a tool call that is already running can complete first. It also does not undo what the agent did or sent earlier, so the app needs its own way to reverse a placed order.

After the interrupt, the session goes `idle` and resumes on the next message, which lets the florist send a corrected quantity. There is one exception: a workflow run can keep the session `running`, and an interrupt ends no workflow run. In that case the app should also send a `user.message` that asks the agent to stop the open runs.